`BetaManagedAgentsAgentToolset20260401Params` is the Java SDK class for the agent toolset in Claude Managed Agents (beta). A built instance is passed to `.addTool(...)` on `AgentCreateParams.builder()`. Its own builder has two kinds of settings: `.defaultConfig(...)` holds the defaults for the toolset, and each `.addConfig(...)` call holds the settings of one individual tool. The `auto` policy shown below needs Java SDK 2.63.0 or later.

```java
.addTool(BetaManagedAgentsAgentToolset20260401Params.builder()
    .defaultConfig(BetaManagedAgentsAgentToolsetDefaultConfigParams.builder()
        .permissionPolicy(BetaManagedAgentsAutoPolicy.builder().build())
        .build())
    .addConfig(BetaManagedAgentsWebFetchToolConfigParams.builder().enabled(false).build())
    .addConfig(BetaManagedAgentsWebSearchToolConfigParams.builder().enabled(false).build())
    .build())
```